Putting initials, a logo or a visual signature onto a PDF in the pdf-viewer plugin can happen in two ways. The user may drag an image file and drop it on the viewer. Alternatively, Claude can add an annotation that points to the picture by local path or HTTPS URL, though not by a data: URI, and leave out `width` and `height` to have them auto-detected. The view-pdf skill calls this annotation type `image`, and its location property is `imageUrl`.